**Reusing the internal organization for PHI-free EFS traffic**

*We already have an internal Claude Platform org for our own staff. Could that double as the "second organization" for customer traffic without PHI?*

It can't. When you offer Enterprise Frontier Safeguards (EFS) to customers and split off the traffic that has no protected health information (PHI), the organization carrying that PHI-free traffic is separate from your internal organization, and it's set to **Customer use**.

How you obtain it depends on the Verification Portal. If the portal offers an organization for customer use, create the second organization there or link one. If it doesn't, ask your Anthropic account team. Your current customer-facing organization continues to handle the PHI traffic without EFS.